After a brewery group on Claude Enterprise added its taproom business as a second organization, the nightly job that collects Claude events kept returning data for the brewing side alone. The developer searched for a way to widen the existing credential.

That credential is a Compliance Access Key for the Compliance API, and its access is set when the key is created. A new key covers one organization unless it is created at admin.claude.com, so the key made in claude.ai for brewing reaches brewing only. The developer needs another key: either a single-organization key for the taproom business, or a key for the parent organization, created at admin.claude.com, which can access every organization under that parent.

Compliance Access Keys are available only to organizations that are part of a Claude Enterprise tenant, so a standalone Claude Console organization can't create one.